**Checklists for analysis tasks with no scripts**

An Agent Skill does not need code to use a checklist, a list of steps that Claude copies and marks off while working. Any complex process with multiple steps qualifies, including pure analysis. One example has Claude read all source documents, identify key themes, cross-reference claims against the material, create a structured summary organized by theme, and finally verify that citations point to the correct documents. That five-step, code-free sequence is the research synthesis workflow.